**I've used Claude Code for a while, and I'm used to watching it run a Bash command, look at the output, edit a file, and so on. Does Code Mode change that rhythm?**

Yes, that rhythm is what it changes. Without Code Mode, Claude Code works as you describe: Claude requests tool calls such as Bash, Read, or Edit directly, and it reads each result before deciding on its next move. In Code Mode, an experimental opt-in that Anthropic announced as a beta on November 12, 2026, Claude writes JavaScript, and that code makes several tool calls in a single step. The difference is where the sequence of calls lives: in a piece of code under Code Mode, or in a series of direct requests without it.